**Is there a Docker Compose version of the CA fingerprint command for a Claude Enterprise MCP tunnel that serves a certificate we issued ourselves?**

There's no separate one. With your own server certificate, a single command covers every deployment type on release 3.0.0 or later. Go to the directory that holds `ca.crt` and run:

```bash
openssl x509 -in ca.crt -noout -fingerprint -sha256 | cut -d= -f2 | tr -d : | tr A-F a-f
```

That `ca.crt` must come from the certificate authority (CA) that signed this install's deployed `tls.crt`, which might not be your newest CA. Match the 64 hexadecimal characters against **Certificates** on the tunnel's page before asking an Owner to revoke anything, since requests fail immediately on any install still using a revoked CA.